**Q: Every join attempt from my Zoom bot fails with "owner not in meeting". What now?**

That message means the owner isn't present. The owner is the holder of the OBF token, the token that lets a Meeting SDK bot join "on behalf of" a user. The Zoom plugin's Meeting SDK Bot (Linux) guide in anthropics/knowledge-work-plugins lists these steps:

1. Verify that the owner has actually joined the meeting.
2. Increase `join_retry_attempts` or `join_retry_interval_ms`, so the bot retries more times or waits longer between tries.
3. Check the meeting's start time, and don't attempt to join before the meeting starts.
4. Consider a webhook that listens for the `meeting.participant_joined` event for the owner.